**My text blocks jumped from index 0 to index 2. Did I lose a chunk of the answer?**

With server-side fallback on, look at what opened at index 1. This Claude API beta (header `server-side-fallback-2026-07-01`) retries refused requests on another model, and the `fallback` block that marks a mid-stream handover takes a content block index of its own.

Take a stream in which `claude-opus-5-5` hands off partway through. The interrupted block is index 0, the `fallback` block is index 1, and the new `text` block is index 2. Code that records only text blocks sees a gap at 1, yet no words are missing: the `fallback` block has no deltas, and the model taking over continues from the text already streamed.